**Q: When I open an SSH remote session in Claude Desktop, what actually makes the connection? Does the app bring its own SSH, or does it use the one on my laptop?**

A: It can be either. Claude Desktop reaches the host of an SSH remote session through one of two clients. The first is the OpenSSH client installed on the device, meaning the `ssh` program. The second is an SSH client built into Claude Desktop itself. The app sometimes calls the second one the "built-in library", which is another name for the built-in client. The platform's default, the `sshTransport` setting (Claude Desktop 1.52386.0 or later), and a few fallback cases decide which of the two handles a given connection.